**I toggled something in Claude Code's `/plugin` menu, closed it, and got a warning instead of my change. Did I do something wrong?**

Nothing went wrong. Changes from the `/plugin` menu are applied through `/reload-plugins`, and Claude Code runs that command for you as the menu closes. If the reload would force a full re-read, meaning your conversation gets reprocessed instead of read from the prompt cache, Claude Code warns you and leaves the reload unapplied. To accept the cost and go ahead, run:

```
/reload-plugins --force
```

Whatever the change costs in caching arrives on the first turn after it applies. Expect that turn to be slower and more expensive once, after which the new prefix of your requests is cached.